Requests that one of your eligible customers makes to serve Claude onward to its own clients can't get zero data retention (ZDR). Route them through your 30-day retention workspace. That customer's traffic may therefore be divided between your two workspaces, because only the portion that is its internal use qualifies for ZDR. This rule is part of separating eligible traffic on Claude Platform, and it holds for the models covered by your Platform Zero Data Retention terms.